Changing a user profile's encryption keys for Claude on Google Cloud's Agent Platform does not require resending its bucket settings. A body containing only `cmek` (customer-managed encryption key control) leaves storage untouched, and a body containing only `storage` (customer-owned storage control) leaves the keys untouched. Both can be sent together. Likewise, an enabled control's map that names only `eu` preserves what `us` has. This keep-what-you-omit behavior belongs to the Claude API's beta Update Google-Managed Data Controls endpoint, `POST /v1/user_profiles/{user_profile_id}/providers/google/data_controls`.